An IT administrator has been asked to feed meeting information into the company's automation pipeline, and he needs two answers to plan the work: who runs the connecting software, and what credential it needs. For the MeetGeek MCP Server, the Claude marketplace listing covers both. The server is designed for self-hosting and secure operation, so his team would run it themselves. It uses a user-provided MeetGeek API key, so he must supply that key. The listing presents the server as "a reliable way to embed MeetGeek's meeting intelligence into enterprise systems, automation pipelines, and AI-driven products," which includes his case. MeetGeek.ai, the service behind it, is an AI-powered assistant that records, transcribes and analyzes meetings.